Two records close out a declined refund. The owner gets one summary line covering the sent reply, the refusal and its reason, the alternative offered and the logged note. The customer's HubSpot contact gets a dated entry headed "Ticket Deflector" listing the transaction, amount, decline, reason, alternative, the item still awaited and any owner commitment. In the made-up case, that item is a video and the commitment is covering the repair if the warranty claim is denied. Both appear in `deny-refund-request.md`, an example for the ticket-deflector skill in Anthropic's Small Business plugin.